"English", "Spanish" or "Other" is all that a hotel-chat router needs back from Claude, so the developer allowed ten tokens per reply. Some guest messages now return no text and land in the wrong queue.

The cause is a `max_tokens` value with no space for thinking. Thinking, the reasoning a model produces before its answer, counts toward that cap, and many Claude models think by default. A response can therefore hit the limit before any text appears, even when the answer is one word.

Raise `max_tokens` enough to hold the thinking plus the answer. The higher number costs nothing in itself, because billing covers the tokens generated and not the cap. If the router's cost needs to fall, lower the effort parameter, which governs how much the model thinks; lower effort usually generates fewer tokens.